**Prefill with extended thinking**

A prefill is assistant text placed at the end of a Claude API request for Claude to continue. It conflicts with extended thinking, the deprecated setting that fixes a thinking budget through `budget_tokens`. The prefilled text becomes the start of the assistant turn in progress, so that turn does not open with a thinking block. The Claude API then serves the request with thinking off. It returns no error, and the response contains no thinking block.